**If a cookbook proposal doesn't fit, what kind of reply does the claude-cookbooks review-issue command have Claude draft?**

Under `.claude/commands/review-issue.md` in anthropics/claude-cookbooks, a proposal that isn't a fit gets a polite explanation of why and a redirect to appropriate resources. The command's example redirect is: "While [topic] is interesting, we focus on showcasing Claude's native API capabilities. We'd encourage you to think about what specific Claude features you want to demonstrate rather than translating patterns from external frameworks." A promising proposal is treated differently: Claude expresses interest and asks clarifying questions if needed. Either way, the reply thanks the person for the proposal.